Deleting a claude.ai chat, file, or project through the Compliance API takes more permission than reading one. A Claude Enterprise integration that only retrieves content needs `read:compliance_user_data`, while one that also calls the delete endpoints needs `delete:compliance_user_data` on top of it. To obtain either scope, the organization creates a Compliance Access Key (`sk-ant-api01-...`) in claude.ai, since no other key type is granted them.